Credentials stay in the `ant` CLI even while a browser tab displays a Claude Managed Agents session, because the tab talks solely to the local `ant` process and that process calls the API. The Claude Console's session viewer comes from a server on `127.0.0.1` that other machines cannot connect to and that stays up until you press Ctrl+C. You start it with the `--web` flag of `ant beta:sessions connect`, in version 1.32.0 or later:

```bash
ant beta:sessions connect sesn_011CZkZAtmR3yMPDzynEDxu7 --web
```

Append `--no-browser` to get the printed URL without a browser launching.